To chart what each support ticket consumes, a helpdesk administrator has been estimating Claude API token use from character counts. Her chart cannot show how much of a prompt was stored for reuse or served from that store.

Each Claude API reply carries real counts in its `usage` object. `input_tokens` and `output_tokens` count input and output. The two prompt caching fields are `cache_creation_input_tokens` for cache writes and `cache_read_input_tokens` for cache reads. The Claude Cookbook on latency optimization reads both cache fields with `or 0`, so that an empty value counts as zero and sums still work. With the Python SDK, `message` is the reply, such as the result of `stream.get_final_message()`:

```python
usage = message.usage
counts = {
    "input_tokens": usage.input_tokens,
    "cache_write": usage.cache_creation_input_tokens or 0,
    "cache_read": usage.cache_read_input_tokens or 0,
    "output_tokens": usage.output_tokens,
}
```